**The regulatory-legal setup showed me ✓, ⚪ and ✗ next to my integrations. What does each one mean?**

Those are the three states that the cold-start-interview skill of the regulatory-legal plugin, in Anthropic's `anthropics/claude-for-legal` repository, uses to report integrations:

- ✓ means connected (tested): a test call to the connector succeeded.
- ⚪ means configured but not verified. Claude uses it when it has no way to test the connection, and adds a one-line how-to sending you to your MCP settings to confirm.
- ✗ means not found. The report then states which manual alternative the feature will fall back to and how to connect the integration.